The `inferenceVertexWorkforce*` keys configure Workforce Identity for Vertex AI in Claude Desktop on 3P (third-party). `inferenceVertexWorkforceAudience` sets the audience, and `inferenceVertexWorkforceUserProject` sets the billing project. `inferenceVertexWorkforceAuthFlow` sets the sign-in flow, and `inferenceVertexWorkforceOidc` is shown in the app as "Workforce Identity IdP (OIDC)". The four are managed-configuration keys in the Connection category that also work with the Admin Console.